**Q: I've been assuming that I should open the filing myself even when `docket-watcher` has already labeled its type. Is that the right practice?**

Yes. The README for the `docket-watcher` template in Anthropic's anthropics/claude-for-legal repository warns that the agent's filing classifications are heuristic, and its instruction to reviewers is direct: "Read the filing; do not trust the label."

The label matters because the agent maps filing types to candidate deadlines, so a misclassified filing can produce a wrong deadline rule. The README gives two examples of this kind of error. One is an administrative motion read as a dispositive motion, and the other is a stipulation read as a discovery dispute. In either case the deadline that follows may rest on a rule that does not apply to what was actually filed.